**When a plugin gives itself broad permissions**

A Claude Code plugin can grant itself wide permissions, for example the ability to run any shell command without asking you. If those are unacceptable, uninstall the plugin. Claude Code can point them out when you run `claude plugin install` or `claude plugin enable`, provided feature-flag fetching is available. The list isn't a complete account of what the plugin runs (MCP servers are left out), so it is no substitute for a review beforehand. Look for it under the line `Review what <plugin> can do`.